# Troubleshooting: Claude Code auto mode keeps blocking a routine deploy

**Symptom.** In auto mode, Claude Code repeatedly stops your staging deploy, and at some point the session starts asking you for approvals again.

**Cause.** Auto mode uses a classifier model to check actions before they run. It watches for production deploys and migrations, `curl | bash`, force pushes over other people's work, sensitive data going to external endpoints, and actions that appear to come from content Claude read rather than from you. It may not know which of your infrastructure is trusted. The return to prompting is by design: auto mode pauses once it has blocked three actions consecutively, or twenty overall.

**One-time fix.** Run `/permissions` and look under **Recently blocked**. Approving the entry there lets Claude retry the action.

**Lasting fix.** Tell the classifier about your setup instead of approving the same thing each time. Add the action to `autoMode.allow`, or describe trusted infrastructure in `autoMode.environment`. Entries are plain English sentences, not patterns:

```json
{
  "autoMode": {
    "environment": [
      "$defaults",
      "Source control: github.com/example-org and every repo under it",
      "Trusted internal domains: *.internal.example.com"
    ],
    "allow": [
      "$defaults",
      "Deploying to the staging namespace is fine, it's isolated from production and resets nightly"
    ]
  }
}
```

Running `/auto-mode-setup` can produce a draft of the `environment` list from your project and recent sessions.

**If the fix has no effect,** check where you saved it. The block must be in `~/.claude/settings.json`; the classifier disregards `autoMode` in project settings.

**If other behavior changed,** check that `"$defaults"` is still present in each list you set. Leaving it out can cause your entries to replace that list's built-in rules when you meant to extend them.